**Q: I want our Claude-powered research agent to give more correct answers. Checking correctness is slow and pricey, but counting how often it runs a search is easy, and more searching probably means better answers. Can I hill-climb on search count?**

Prefer an eval that measures correctness itself. An eval used for hill-climbing (repeatedly changing the app and re-scoring it on a fixed eval) should measure the outcome you want to improve, and search count is only a behavior you assume correlates with it. There is one allowance. If the real outcome is too expensive to measure every round, you can use a behavioral proxy on two conditions: state up front that the score is a proxy, and run the winning version on the real correctness eval once at the end.